**Q: How should I word a rule for when I can trust an AI model more, based on my own benchmark? An example would help.**

The Claude Academy course AI Fluency for Scientists (beta) gives a three-part form for a rule that links a benchmark result to a change in your work: "when this item passes this reliably, I will make this change and keep this check." An item is one task in your benchmark. The course's example reads:

> When this item passes three runs in a row, I will stop checking every plate and check one in five.

Here the reliability bar is three consecutive passes, the change is to stop checking every plate, and the retained check is one plate in five. Any check that protects patients or that a regulator requires must be kept.